The confirmation test for a plugin hook in Claude Desktop on 3P checks that a plugin installed through Claude Code managed settings really runs its hook. Sign in to a device as a user who has never loaded the plugin. Send a first message in a new task, send another first message in a new Code session, and check that the hook ran each time. The check is worth doing because a session whose marketplace clone fails continues without the plugin and says nothing in the conversation.